A veterinary supplier's reorder agent checks stock, then looks up lead times, then decides what to buy. Its loop keeps only Claude's visible text and tool requests between steps, and the developer wants the agent to build on what it worked out earlier.

Adaptive thinking fits: Claude determines how much reasoning each request needs. It works with one tool call or several, so the agent can reason between calls and carry that reasoning across turns. In the Python Messages API call to `claude-opus-5-6`, the developer sets `thinking={"type": "adaptive"}` and stores each full response, thinking blocks included:

```python
messages.append({"role": "assistant", "content": response.content})
```

Thinking blocks hold Claude's reasoning and are required when the loop returns tool results. They go back unchanged, even the empty ones, so the filtering step has to be removed. A forced tool call skips thinking or returns an error.